# Worked Example: From Candidate Issues to a Review Comment

Anthropic's Code Review Plugin scores every issue that its agents raise on a pull request (PR) from 0 to 100 for confidence. The scale has five reference points:

| Score | Confidence | Meaning |
|---|---|---|
| 0 | Not confident | False positive |
| 25 | Somewhat confident | Might be real |
| 50 | Moderately confident | Real but minor |
| 75 | Highly confident | Real and important |
| 100 | Absolutely certain | Definitely real |

Suppose that `/code-review` scores three hypothetical issues at 50, 75 and 100. Only issues at 80 or above are reported, so the first two are dropped, even though 75 is labeled "real and important". The issue at 100 appears in the review.

Six kinds of finding are filtered as false positives: pre-existing issues that the PR did not introduce, code that looks like a bug but isn't, pedantic nitpicks, issues that linters will catch, general quality issues (unless they are in CLAUDE.md, the repository's guideline files), and issues with lint ignore comments.

Surviving issues are written up under a "Code review" heading with a count, then numbered. This is the start of the sample comment in the plugin's README:

```markdown
## Code review

Found 3 issues:

1. Missing error handling for OAuth callback (CLAUDE.md says "Always handle OAuth errors")

https://github.com/owner/repo/blob/abc123.../src/auth.ts#L67-L72

2. Memory leak: OAuth state not cleaned up (bug due to missing cleanup in finally block)

https://github.com/owner/repo/blob/abc123.../src/auth.ts#L88-L95
```

Each entry gives its reason in parentheses: the first cites a CLAUDE.md rule, and the second names the cause of the bug. A GitHub link follows, which in a real review carries the full commit SHA and the line range.